**Server tool billed twice after our "drop the token and resend" logic**

*Claude API, server-side fallback beta, structured JSON output on `claude-opus-5-6`. A refusal came back, redeeming its fallback credit token gave a 400, and we resent without it. What should we have done?*

Return the error to your caller. A retry runs the server tool again and bills it again, so sending the request without the token is right only when no server tool ran.

The 400 belongs to a known case. When the requested or a fallback model is later than Claude 5.5, a refusal that follows output not matching your schema can end fallback, streaming or not. If the mismatched output was JSON, redeeming the token can return 400. If it was a tool call, the refusal carries no fallback credit token at all.